**Troubleshooting: an organization is missing from Claude's Merge Organizations list**

*Symptom.* Someone in a Claude Team or Enterprise organization wants to invite another organization into their parent organization, the entity that stores shared single sign-on (SSO) settings. They click "Invite" under Merge Organizations, and the organization isn't listed.

*Cause 1: it isn't among the displayed results.* The list shows only a limited number of results at a time. Search for a distinctive part of the organization's name. An organization ID won't work as a search term, because search matches names only.

*Cause 2: a member's email is on another domain.* One member with an address outside the parent's verified domains is enough to hide the organization. This follows from the merge requirements: the initiating organization must have verified domains in its parent, and all members of the invited organization need addresses matching them. Domains are verified at the parent level, which is also required before SSO can be configured, and a domain that one parent has verified can't be claimed by other parents.

*Cause 3: it already has a parent.* The organization may belong to another parent organization with separate verified domains and SSO, and an organization in that position can't be merged. Contact support to have it detached. Detaching clears that organization's existing domain verification and its SSO/SCIM configuration (SCIM is one of the user provisioning methods), so confirm that its admins are aware before making the request.

*Once it appears.* The invitation still needs approval from the invited organization, given by an Admin if it is a Console organization or by an Owner if it is a Claude organization.